**Code review: a result handler for the Claude API code execution tool**

The submitted Python helper receives a tool result block as a dictionary:

```python
def summarize(block):
    result = block["content"]
    return result["stdout"]
```

**Comment 1: errors break this function.** A failed tool call puts an `error_code` in `content`, with no `stdout`. Handle that first:

```python
def summarize(block):
    result = block["content"]
    if "error_code" in result:
        return f"tool error: {result['error_code']}"
    if result["type"] == "bash_code_execution_result":
        return result["stdout"] if result["return_code"] == 0 else result["stderr"]
    return result["type"]
```

**Comment 2: test every code.** Both sub-tools, bash and the text editor, share four codes. They are `too_many_requests` (tool usage rate limit exceeded), `invalid_tool_input` (bad parameters), `execution_time_exceeded` (call ran past the maximum time) and `unavailable` (temporary outage).

**Comment 3: two codes belong to one sub-tool each.** Bash returns `output_file_too_large` if command output surpasses the maximum size. The text editor returns `file_not_found` if the file for a view or edit operation is missing. Add fixtures for both.

**Comment 4: the caller treats every response as finished.** A response can carry the `pause_turn` stop reason, which means the API paused a long-running turn. The caller should pass that response back as-is in another request so Claude continues. That request must also include the response's container ID in `container`; otherwise it starts in a new container without the files from earlier in the turn.